**Truncated, re-wrapped or quietly stripped reasoning**

A storage layer that cuts reasoning text to fit a column, or re-wraps its lines, changes the block, and the Claude API answers a modified block with a 400 of its own. Retry logic can then hide the trouble by removing the blocks after a 400 and logging nothing. Filters and reordering steps also alter what gets replayed. On Claude Fable 5.1, Claude Haiku 5.5 and other preserved thinking models, where signatures tie reasoning to earlier history, these behaviors are found by reading every code path that touches `thinking` or `redacted_thinking` blocks.